Citations and a readable title remain available when a Claude Messages API request refers to a file by ID. Both settings are placed at the same level as `source`, not inside it: `citations: { enabled: true }` switches citations on, and `title` holds a name such as "Q4 Report". They belong to the `document` content block that references the Files API file, shown here in TypeScript.

```typescript
{
  type: "document",
  title: "Q4 Report",
  citations: { enabled: true },
  source: { type: "file", file_id: "file_011CNha8iCJcU1wXNR6q4V8w" },
}
```